**Testing generated Python for valid syntax**

Whether a model's generated Python is syntactically valid can be settled by parsing it to an abstract syntax tree. If the parser accepts the text, the code grader awards 10; if it raises `SyntaxError`, the score is 0. The Claude Academy course "Claude with Google Cloud's Vertex AI" performs this check with `ast.parse` from the `ast` module, wrapped in a Python helper called `validate_python`:

```python
import ast

def validate_python(text):
    try:
        ast.parse(text.strip())
        return 10
    except SyntaxError:
        return 0
```